**Q: I've used plenty of APIs where an update replaces everything. With the Claude API's project tags, I believe I can send only the keys I'm changing and the rest survive. Is that correct?**

Yes. The beta Update Project Tags endpoint merges your changes into the tags that the project already has:

```
POST /v1/organizations/apps/projects/{claude_project_id}/tags
```

The call can set tags or remove them, and values for any keys that you don't name in the request are kept. Leaving a key out of the request therefore doesn't remove that tag from the project. To read a project's tags, use Get Project Tags, which is a `GET` request on the same path.